Weeks after launch, Elena notices that the web address of her team's listing in the Claude connector directory still carries an early working name for their mapping product. She looks through the dashboard at claude.ai/directory/manage for a way to tidy it up.

That part of the address is the URL slug, and it is locked. Because the slug determines the listing URL, it becomes permanent once the connector is published, and it is not among the fields that an author can change on the submission detail page.

Elena can still adjust what people read on the listing. The tagline, description, icon, and company details are editable, and so is the display name, although renaming a published server affects existing users and requires re-review. For the team's next connector, she plans to settle the slug before publication.